Inner TLS, one security layer of MCP tunnels on Claude Platform (research preview), begins at Anthropic's back end and ends at the proxy running in your network. The proxy terminates it with a certificate held by you alone. Its job is to block payload inspection, so neither Cloudflare, which provides the transport, nor another network intermediary can read Model Context Protocol (MCP) requests or responses. Connection metadata remains visible to Cloudflare.